Devon, a data analyst with low vision, is sitting at a terminal with his screen reader running. He is about to launch Claude Code to help with a script, and he would like plain-text output without first opening and editing any settings.

The command-line flag `--ax-screen-reader` fits his case. Running the following command turns on Claude Code's screen reader mode:

```
claude --ax-screen-reader
```

Screen reader mode is an opt-in feature of the Claude Code CLI. It renders the interface as plain text so that someone using a screen reader can follow what Claude is doing without a terminal layout getting in the way. The flag is one of three switches for it; the other two are the environment variable `CLAUDE_AX_SCREEN_READER=1` and the setting `"axScreenReader": true`.